The credit from an unused prepaid annual Claude Team term stays on a workspace's billing account when that workspace, now on the Claude Team plan for scientists, has only Standard seats. Those seats cost $0 per user per month, so the monthly invoices are $0 and there is nothing for the credit to pay. It remains on the account until a charge is generated, for example when Premium seats are added.